A chief investment officer has two minutes between meetings. He asks an associate whether the rates report she is generating will state its conclusion at the top or make him dig through tables to find it.

It is designed to open with the conclusion. The `/macro-rates` command in the LSEG Financial Analytics Plugin, held in Anthropic's anthropics/financial-services repository, tells Claude to present a dashboard with clearly labeled sections, to lead with the overall macro assessment, and then to detail each component.

The dashboard has six parts: a macro summary table, the yield curve with slope metrics, the real rate decomposition, a swap spread table, historical context, and an overall macro-rates assessment of 2-3 sentences. He can read that short assessment first and use the section labels to find any component he wants to check.